The initiating-coverage skill's report template, part of the equity-research plugin in Anthropic's anthropics/financial-services repository, follows its projected financial model with key assumptions and charts. Four kinds of assumption are listed: revenue growth drivers, margin progression, capital expenditure (CapEx) as a percentage of revenue, and working capital. Three charts are requested as well. A revenue bridge shows the growth drivers, a margin waterfall shows the path to profitability or margin expansion, and a third chart shows the free cash flow trajectory.